**Code review: capturing the plan from a test-generation response**

This Python snippet comes from the Claude Cookbook recipe "Generate synthetic test data for your prompt template" (published August 16, 2024), which uses the Claude API to invent values for a prompt template's variables. Here `result` holds the generated text.

```python
planning_match = re.search(r"<planning>(.*?)</planning>", result, re.DOTALL)
if planning_match and not planning_text:
    planning_text = "<planning>\n" + planning_match.group(1).strip() + "\n</planning>"
```

**What is being parsed.** In this recipe Claude writes a `<planning>` block ahead of the variable values. The block reasons, variable by variable, about who would provide the value in production and what a realistic value would be. `re.DOTALL` lets the pattern match across line breaks, which a multi-line plan requires.

**The `not planning_text` check.** The assignment runs only when `planning_text` is empty, so a plan that is already stored is not overwritten by a later response. Editing the planning further is one of the next steps that the recipe recommends, and the check leaves an edited plan in place.

**What to add next.** The snippet handles one response. To build a larger collection, the recipe suggests running the generation code in a loop.

**Whether a large collection is useful.** Realistic inputs are, in the recipe's words, "half the battle in getting ideal input/output pairs" to use as examples inside a prompt. The recipe also said that the arrival of prompt caching made it a better time than ever to add many examples to a prompt in order to improve Claude's performance.